# Walkthrough: an analyst's afternoon in unified Claude

Dana's company runs Claude Enterprise with Chat and Cowork unified turned on, so Chat and Cowork are one experience. Her admin has switched off three approval modes: Skip all approvals, Automatically approve, and Always allow.

She starts on the web by pasting meeting notes and asking for a summary. Claude answers in chat, where questions, brainstorming, and summaries of pasted text usually remain.

Next she asks for an analysis of a sales dataset. Dana selects no mode. Claude decides to upgrade the chat to a workspace, as it does when a task involves running code, creating or editing files, analyzing data, or working across connected tools. The same conversation continues in an isolated cloud sandbox, and the finished work comes back for her review. No approval prompt appears, because shell and file work inside that sandbox doesn't ask.

Then she wants figures from a connector, and here Claude asks first. With the three modes off, it would also ask before using a linked computer, meaning a machine she has connected through the desktop app. Whether her web session may use that computer at all depends on Computer access and Trusted Devices. These settings cover web, mobile, and scheduled tasks and require members to verify each new device.

Depending on the task, agentic work like the analysis can use more tokens than a quick chat. Pricing is still usage-based and existing spend controls apply: limits at the organization, group, and member level, and pooled group budgets, which give a group one shared monthly amount.